The calendar connector on a user's Claude account lets Claude Tag block time by creating a calendar event from a direct message (DM). Claude creates the event when the user asks, and only then. For example, if Claude's Monday post listed a security summary due on Wednesday, the user can reply under that post and ask Claude to block time for it.